Seeing a price next to a Claude model does not always mean that any developer can use it. Three listed models require an application first: the organization applies to the Anthropic verification program that covers its use case, for example the Cyber Verification Program, and only verified organizations get the model. Anthropic calls this limited access, and the limited availability label appears on Claude Mythos 5.2, Claude Mythos 5.1 and Claude Mythos 5.